A marketing coordinator named Devon wants Claude to apply Acme's colors and fonts to every deck. He starts a custom skill, a folder with a `SKILL.md` instruction file that Claude loads for matching tasks. He calls the folder `Brand Stuff` and types `name: Acme Brand_Guidelines` in the frontmatter, the YAML block at the top of the file.

That name breaks the rules. The `name` field accepts only lowercase letters, numbers, and hyphens, so capitals, spaces, and underscores are out. It can run up to 64 characters, and it must match the skill's directory name exactly. Devon renames the folder `brand-guidelines/` and changes the field to agree:

```markdown
---
name: brand-guidelines
description: Apply Acme Corp brand guidelines to presentations and documents, including official colors, fonts, and logo usage.
---
```

If he changes either name later, he has to change the other to match.